**Is there a way to look up just one person's membership in a Workspace through the Claude API?**

*I only care about a single user in a single Workspace. Does an endpoint exist for that?*

Yes. The endpoint is called Get Workspace Member, and it belongs to the organization part of the Claude API. You give it the ID of a Workspace and the ID of a User, and it returns the membership record for that one user in that one Workspace as a `WorkspaceMember` object. The request is a GET to `/v1/organizations/workspaces/{workspace_id}/members/{user_id}`. In the example response, the record shows the object type, both IDs, and the role that the user holds in the Workspace.